During ticket-release rushes, a concert venue's Java chatbot sometimes gets error responses from the Claude API. Its status panel then shows a hard-coded "try again in a minute", and the developer would prefer to show what the response itself said about waiting.

In the Anthropic Java SDK, every exception thrown for an API error response extends `AnthropicServiceException`. Catching that class gives access to `headers()`, which reads the headers of the failed response. For example, `e.headers().values("retry-after")` returns the values of the `retry-after` header as a list.

```java
try {
    Message message = client.messages().create(params);
} catch (AnthropicServiceException e) {
    var retryAfter = e.headers().values("retry-after");
    System.out.println("retry-after: " + retryAfter);
}
```

This handler is for error responses. A failed request can have other causes, such as a connection failure, and the common parent for all failed requests is the unchecked `AnthropicException`.